Full S3 permissions are attached, yet an export job at a music-lesson marketplace is refused on every call to the bucket that holds its Claude transcripts. The job's role is `anthropic-efs-exporter`, filed under the IAM path `/automation/`. The name is the cause. A customer-held bucket for Claude Platform's Enterprise Frontier Safeguards (EFS) has two policy statements that deny `s3:*` by role name:

- `NoAnthropicRoleUnderAPath` refuses any ARN like `role/*/anthropic-efs-*`, which matches this job.
- `OnlyThisStacksAnthropicRoles` refuses any `role/anthropic-efs-*` unless it is `anthropic-efs-${RoleDigest}-*` in the bucket's own AWS account.

Dropping the path would therefore only move the job from the first deny to the second. `RoleDigest` is the 20-character value in the names of the stack's own roles. The fix is a role such as `transcript-exporter`, with `anthropic-efs-` in neither its name nor its path. The bucket policy itself must stay unedited.